An insurance quoting service adds one to a counter in its own database whenever the team revises the assistant's prompt. The developer wants the real number from the platform, so that the counter cannot drift.

With Claude Managed Agents in the Anthropic Go SDK, the number comes back from the update call. `client.Beta.Agents.Update` (in the SDK's `Beta` namespace) returns two values: the updated agent and an error. An agent is immutable per version, so an update that changes it creates a new version, and the returned agent's `Version` field holds that new number.

```go
updatedAgent, err := client.Beta.Agents.Update(ctx, agent.ID, anthropic.BetaAgentUpdateParams{
    Version: anthropic.Int(agent.Version),
    System:  anthropic.String("You explain quotes in plain language."),
})
if err != nil {
    panic(err)
}
fmt.Printf("New version: %d\n", updatedAgent.Version)
```

The service checks `err` first, then stores `updatedAgent.Version`, which prints with `%d`.